**Q: One of my people has a time-off request in Gusto that I haven't approved yet. My understanding is that payroll-prep won't pay that as a day off. Correct?**

Correct. The payroll-prep skill in Anthropic's small-business plugin treats a pending request as a flag for you, not a paid day. It pulls leave for the period with `list_time_off_requests` using `status: approved`, and every approved day is paid as PTO (paid time off) or sick, never as worked. Balances come from `get_time_off_balances`, which the check for PTO beyond the available balance reads against. Rates and classifications come from the `list_employees` roster with each person's compensations. Rates are taken from Gusto, never from a timesheet.